A clean verification run says nothing about an access for which no Access Transparency event was ever written, and it cannot vouch for the accuracy of an event's account of what happened. Passing means only that committed content stayed the same afterward. Coverage and delivery timing for Access Transparency events remain what they would be without any verification. These limits belong to the transparency log, the beta feature on Claude Platform that supplies signed checkpoints and Merkle proofs.